**How do I keep a skill file's text out of Terraform state?**

*I publish a skill with `anthropic_skill` and would rather not have the whole file copied into state. Does it matter how I supply the file?*

It does. In the Anthropic Terraform provider (in beta), `anthropic_skill` publishes a folder of files as a skill, and each `file` block sets `path` plus exactly one of `source` or `content`. With `content`, the text is written in the configuration, and state stores that text. With `source`, you give the path of a file on disk, and state stores only the file's hash. Use `source` for your case:

```hcl
file {
  path   = "my-skill/SKILL.md"
  source = "my-skill/SKILL.md"
}
```

Binary files also work with `source`.